**"Create workspace" in the Claude Console**

The "Create workspace" button on the Workspaces page of the Claude Console (platform.claude.com/settings/workspaces) starts a new Workspace, which is a collaborative space for separating API resources by use case. Only Organization Admins can create one. After clicking the button, the admin enters a name and selects a color, which helps identify the Workspace in the Console. Clicking "Create workspace" a second time finalizes it, and the new Workspace appears in the list.